**Did the Claude Science desktop app go away? I used it for months and I don't want to lose my work.**

Yes, the standalone Claude Science desktop app has closed. Claude Science itself continues, but it has moved into Claude, where it is now something that you turn on. There is no separate Claude Science app to open anymore.

Because you used the old app, you can add your earlier work to Claude at claude.ai/move-claude-science. A migration FAQ is also available for former users of the app who have questions about the move.